**Silencing plugin tips while the Discover pin remains**

A Claude Code user who no longer wants marketplace plugin suggestions below the spinner, or the one-line plugin notice at session start, can remove both together. The matching plugin will still be pinned first in the `/plugin` Discover tab, since that placement ignores the settings involved. There are two ways to get this result. One replaces the built-in tips by using a `spinnerTipsOverride` with `excludeDefault`. The other, available to a user or a project, is to set `spinnerTipsEnabled` to `false`.